**Troubleshooting live previews in Claude Managed Agents**

Live previews are the `event_start` and `event_delta` events that a Managed Agents stream sends during generation when the connection includes the `event_deltas[]` query parameter.

**The stream request returns a 400.** Check the values of `event_deltas[]`. The parameter is repeated once per event type and takes only `agent.message` and `agent.thinking`, so a value such as `agent.tool_use` is rejected. Sending more than 100 values also produces a 400.

**The URL misbehaves when typed in a shell.** Unquoted `[]` is treated as a glob pattern. Wrap the URL in quotes, or write the parameter name as `event_deltas%5B%5D`.

**The session history contains no preview events.** This is expected. `event_start` and `event_delta` exist only on the live stream, and `GET /v1/sessions/{id}/events` never includes them. They are also the only event types outside the `{domain}.{action}` naming convention, so a parser that requires a dot in every type name needs to allow for them.

**A subagent's text never previews on the session stream.** The session-level stream previews the primary thread alone, and child previews are not copied to it. Open the subagent's thread stream, `GET /v1/sessions/{sid}/threads/{tid}/stream`, with its own opt-in and a separate accumulator for that connection.

**An `agent.thinking` preview starts and no text follows.** Nothing is missing. For thinking, the stream emits just the `event_start`, with no deltas, and the concluding buffered `agent.thinking` is likewise empty of thinking content. It serves only to indicate progress.